**Q: Do my Claude Code spend tags stick between sessions? Also, a teammate doesn't see `/tags` at all.**

For Claude Enterprise session tags, persistence depends on where you work. In the terminal, a conversation's tags come back when you resume it on the same computer with Claude Code 2.1.346 or later. Run `/tags` again on earlier versions, in a new conversation, or after reloading the VS Code window.

The `/tags` command needs version 2.1.345 or later. If it's missing, your teammate should restart Claude Code, or run Developer: Reload Window in VS Code. They should also check telemetry: `/tags` and `/project` need feature-flag fetching, so neither appears when telemetry is turned off.